Around 50 tickets on a Notion board, each covering one specific task, plus an entire PRD (product requirements document), came before the build itself, according to Austin Burgess. With that plan in place, he split the work into separate workflows that ran in parallel. This experience lay behind the advice to map out a whole project before building any part of it, which Burgess's team offered after winning the Claude Opus 4.8 Build Day hackathon with Tekton.